Claude Haiku 5.5 is Anthropic's example of a smaller model to try for legal summarization on the Claude API when cost becomes a concern, whether because the documents are large or because there are many of them. It is the second option, not the first. Legal summaries must be accurate, so the recommended starting model is Claude Opus 5.6.